An application that calls the Claude API without streaming gets little from timing the moment at which the first text or tool call appears. That number begins to matter after the application adopts streaming, and not before. The metric with this limitation is time to first output (TTFT), also called time to first visible output, which is best suited to responses that someone watches as they stream.